Ironclad, DocuSign / DocuSign CLM, iManage, Definely and Box are contract and document connectors in Anthropic's Claude for Legal. For `commercial-legal`, Ironclad reads the contract register, renewal dates and clauses, and DocuSign gives envelope status, executed contracts and CLM metadata. For both `commercial-legal` and `corporate-legal`, iManage reads matter workspaces and document versions from the DMS (document management system), and Definely does in-document drafting and defined-terms checks. Those four need a customer subscription. Box reads files and folders in VDRs (virtual data rooms) and matter rooms for `corporate-legal`, from the user's own tenant.